Worker privacy, opt-in use, and worker governance are three conditions that one domestic worker organization sets for AI. Two further requirements sit beside them: the technology has to enhance the quality of work and not degrade it, and human-centered care must remain at the heart of everything. These core principles were ratified at the national assembly of the National Domestic Workers Alliance, the organization that built Ask Aya.